`InScope` is the counting query in the inventory step of tres-rollup-rules, a skill in the TRES Finance plugin for Claude Code that proposes rules for consolidating repetitive sub-transactions. It returns the total number of sub-transactions in the analysis window.

```graphql
query InScope($ts_Gte: DateTime, $ts_Lte: DateTime) {
  subTransaction(timestamp_Gte: $ts_Gte, timestamp_Lte: $ts_Lte) { totalCount }
}
```

When all history is being analyzed, the timestamp arguments are omitted entirely. The skill then has Claude report how many wallets, existing rules (with the active count) and in-scope sub-transactions it found.